**Q: Steps for the tax estimate in the small-business plugin's tax-season-organizer skill?**

The gotchas.md reference file for that skill, in Anthropic's knowledge-work-plugins repository, works through five steps:

1. Net profit is gross revenue minus expenses.
2. Self-employment (SE) tax is net profit × 92.35% × 15.3%.
3. Adjusted net is net profit minus half of the SE tax, which is the deductible half.
4. The federal tax estimate is adjusted net × the bracket rate.
5. The total is the SE tax plus the federal tax estimate.

In the file's made-up worked example, gross revenue is USD 120,000, expenses are USD 45,000, net profit is USD 75,000, and the bracket rate is 22%. The plugin's README says such outputs should be reviewed by the owner and, where appropriate, a qualified professional.